Before writing any provisioning code, a developer at a language-school franchise is asked to set up Claude Platform for a placement-test grader, a parent-facing chatbot and some staff utilities. His instinct is to create divisions as needs arise and label them with initials.

Those divisions are workspaces, and their structure is best decided before any are created. Three needs shape the plan:

- **Billing:** which costs need to be allocated to which group.
- **Access control:** who should reach which project.
- **Usage tracking:** which consumption needs to be reported separately.

Each workspace then gets a name that states its purpose. "Production - Customer Chatbot" suits the parent-facing bot, and "Dev - Internal Tools" suits the staff utilities under development. Names in that form show both the environment and the product. The default workspace is the exception, since it cannot be renamed.